The container image of the docker-memory demo in Anthropic's claude-quickstarts repository is `python:3.12-slim` with the `anthropic` SDK (1.9.0 or later) and the tools `rg`, `git`, `curl` and `jq`. Inside it, `worker.py` pulls the sessions token out of the per-session secret and calls `EnvironmentWorker.handle_item()`. That call covers memory download and sync, tool dispatch, the lease heartbeat, and force-stop on exit.